**Experienced with OIDC, new to Claude. Are there discovery fields for signing in with Claude that advertise more than my particular app will ever see?**

Two fields do that in signing in with Claude, which is in beta.

`id_token_signing_alg_values_supported` names both `ES256` and `RS256`, yet one app uses one of them. ID tokens use ES256 unless you switch the app to RS256 in the Claude Console. Accept only the algorithm that your app is set to, except during a switch.

`subject_types_supported` names `public` and `pairwise`, yet the `sub` that your app receives is pairwise every time. Don't build on the `public` entry.